**Briefing: the connector dashboard in Claude (June 8, 2026)**

On June 8, 2026, Anthropic published a Claude changelog entry titled "See how your connector performs across Claude." The entry carried a Beta label and announced two changes for people who publish connectors in Claude's connector directory, the catalog to which connectors are submitted.

The first change is a dashboard. Anyone who publishes a connector in the directory gets a view of how that connector performs across Claude products. The changelog summarizes its scope as adoption, errors, and latency. One part of the dashboard breaks usage down by product, showing the connector's tool calls in Claude, Claude Code, Cowork, and more.

The second change concerns submission. Connectors can be submitted to the directory in-app, from inside Claude.

At the time of the announcement the dashboard was in public beta, and it is located on the Submissions page. Access has two conditions. The account must be on a Team or Enterprise plan, and the person must hold Admin or Owner access. On Enterprise, Owners have one more option: they can delegate access through a custom role.

The changelog files the entry under the product Claude, the feature Plugins, and the department Engineering, with Team and Enterprise as the account types.